Strict tool use, set per tool with `strict: true` on the Claude API, enforces JSON Schema on Claude's tool inputs. Beyond the 4-series, it supports these models:

- Fable: `claude-fable-5-2`, `claude-fable-5-1`, `claude-fable-5`
- Mythos: `claude-mythos-5-2`, `claude-mythos-5-1`, `claude-mythos-5`, `claude-mythos-preview`
- Opus: `claude-opus-5-6`, `claude-opus-5-5`, `claude-opus-5`
- Sonnet: `claude-sonnet-5-6`, `claude-sonnet-5-5`, `claude-sonnet-5`
- Haiku: `claude-haiku-5-5`

That makes fourteen models across five families.